Assembling a Java request in which Claude can call tools and the SDK executes them starts with the right imports. The Claude API's tool runner is in beta, and its request builder is the beta `MessageCreateParams`. `AnthropicOkHttpClient.fromEnv()` supplies the client. On the builder, `.model(Model.CLAUDE_OPUS_5_6)`, `.maxTokens(1024)` and `.addUserMessage(...)` describe the request, and every `BetaRunnableTool` (here `calculateSum`) is registered separately through `.addTool(...)`.

```java
import com.anthropic.client.okhttp.AnthropicOkHttpClient;
import com.anthropic.helpers.BetaRunnableTool;
import com.anthropic.helpers.BetaToolRunner;
import com.anthropic.models.beta.messages.MessageCreateParams;
import com.anthropic.models.messages.Model;

BetaToolRunner runner = AnthropicOkHttpClient.fromEnv().beta().messages()
    .toolRunner(MessageCreateParams.builder()
        .model(Model.CLAUDE_OPUS_5_6)
        .maxTokens(1024)
        .addUserMessage("What's 15 + 27?")
        .addTool(calculateSum)
        .build());
```